Consider this JSON body, which shows a single user granted the `admin` role on a project, followed by pagination fields:

```json
{"data": [{"granted_at": "2019-12-27T18:11:19.117Z", "role": "admin", "type": "user", "user_id": "user_id"}], "has_more": true, "next_page": "next_page"}
```

The `data` array carries the collaborator entries, `has_more` reports that further records exist, and `next_page` holds the token for fetching them. This is the shape of a 200 response from `GET /v1/compliance/apps/projects/{project_id}/collaborators`, the Claude Compliance API's List project collaborators endpoint.